`web_fetch` is the built-in tool in Claude Managed Agents (beta) that fetches content from a URL. It belongs to the agent toolset, the tools Claude can use autonomously in a session, and it is offered on the Claude API and Claude Platform on AWS. Amazon Bedrock does not provide it. The same limit applies to its companion `web_search`, which searches the web for information.